**How do I show a Claude chat to just two colleagues without putting it out on the open web?**

Invite them by email. In Claude, sharing a chat with specific people means entering their email addresses in the chat's share dialog, and it is the default way to share. The chat stays private to the people you pick. They see a snapshot of the conversation, but they can't reply, copy it into their own account or continue it.

The alternative is a public link, which lets anyone who has the link view the chat. That suits a wider audience, though public links aren't available on Team and Enterprise plans. For two named colleagues, email invites are the right fit.